The `anthropic_skill` resource of the Anthropic Terraform provider has seven read-only attributes. `id` is the Claude skill's unique identifier and `type` is the object type. `created_at` records when the skill was created, and `updated_at` when its latest version was last updated. `latest_version_id` is the ID of the newest version. `source` says where the skill comes from and is `custom` for a skill that Terraform manages. `source_sha256` maps file paths to the SHA-256 of files uploaded through a `file` block's `source` argument.